Embedding a regular app by its URL is among the easiest ways for a Model Context Protocol (MCP) server to offer an interface, yet the HTML-only first version of MCP Apps did not include it as a content type. Concerns about model visibility, about content that can't be screenshotted and about the review process caused the deferral. SEP-1865 (created 2025-11-21, preserved in Final status as a historical record) pointed to one possible route: external URLs may effectively be supported with a capability it introduced, named `externalIframes`.